# REQUIRED and ADVISABLE Gaps in the policy-monitor Skill

The privacy-legal plugin, in Anthropic's GitHub repository anthropics/claude-for-legal, includes a skill called policy-monitor. In sweep mode, the skill has Claude read saved outputs, such as privacy impact assessments (PIAs) and reviews of data processing agreements (DPAs), and compare the practices they record with the company's privacy policy. Every item flagged in that comparison goes into one of two classes.

**REQUIRED updates.** A gap is REQUIRED in two situations: the policy makes a commitment that the reviewed output contradicts, or the processing is occurring and the policy has no coverage of it at all. The skill's reasoning is that leaving the policy unchanged creates a material misrepresentation. Its hypothetical illustration is a policy that says "we collect name, email, and payment information" and is silent about location, while a PIA has approved collecting location data. The company in that case is gathering data it hasn't disclosed.

**ADVISABLE updates.** A gap is ADVISABLE when the policy is silent but does not conflict with the practice. The processing can be defended without changing the policy, though the policy is cleaner with the change. The skill's hypothetical here is a policy stating "we may share data with service providers" and a DPA signed with a new analytics vendor. The policy does not name that vendor and does not exclude it either, so the advice is to add the vendor to a named subprocessor list if the company maintains one.

The two examples differ in what the existing wording reaches. The collection sentence lists three kinds of data and location is not among them, whereas the sharing sentence already speaks of service providers in general.